**Planning notes: matching Outlook and Teams tasks to permissions in the Microsoft 365 connector for Claude**

An administrator who knows what members want from Claude can trace each task to a read-only connector tool and its main Microsoft Graph permission. These notes apply to work or school accounts.

*Finding email* uses `outlook_email_search`, backed by Mail.Read, or Mail.Read.Shared for shared mailboxes.

*Checking calendars* uses `outlook_calendar_search`, backed by Calendars.Read, or Calendars.Read.Shared for shared calendars. Scheduling questions go to `find_meeting_availability` and `outlook_find_available_time`, which both depend on Calendars.Read.Shared. When MailboxSettings.Read is granted, tools that deal with dates or times draw the user's time zone from it.

*Browsing Teams* takes `teams_list_teams` (Team.ReadBasic.All), `teams_list_channels` (Channel.ReadBasic.All), and `teams_list_channel_messages` (ChannelMessage.Read.All). Chats are listed by `teams_list_chats` (Chat.Read). `chat_message_search` spans chats and channels, so it uses both Chat.Read and ChannelMessage.Read.All.

A permission name ending in `.All` doesn't widen anyone's reach. All of these are delegated permissions, which means Claude works with the signed-in user's own access. Members get only the Microsoft 365 data they're already permitted to see. Other users' private files and emails stay out of reach, and SharePoint sharing settings and folder permissions can't be bypassed. The connector doesn't itself evaluate Microsoft Purview data loss prevention (DLP) policies.

Admin consent grants every permission the connector requests, so the mapping above isn't a complete list for a permissions request.